**Q: Where does the environment key come from, and does Anthropic rotate it for me?**

You generate it yourself in the Claude Console. In Claude Managed Agents (beta), the environment key is what the worker of a self-hosted sandbox authenticates with; the worker is the program you run to carry out the agent's bash and file tool calls. Rotation is not handled for you. As operator of the worker hosts, you both store the key and rotate it.

Check your platform before looking for a key at all. On Claude Platform on AWS and on Claude Models on Google Cloud (Anthropic managed), workers have no environment key. They authenticate with that platform's credentials in its place.